A flower wholesaler's developer checked only the outermost layer of each input definition for forbidden keywords, found none, and still has a definition that breaks the rules. It belongs to a custom tool, one run by the wholesaler's own code, for a Claude Managed Agents agent (beta):

```json
{
  "type": "object",
  "properties": {
    "stems": { "type": "array", "items": { "$ref": "#/$defs/Stem" } }
  }
}
```

The two restrictions on `input_schema` reach to different depths. Reference keywords such as `$ref` are rejected anywhere in the schema, so this one counts even though it sits two levels down inside `items`. The combinators `oneOf`, `anyOf`, and `allOf` are rejected at the top level of the schema.

Her check therefore needs two passes: a recursive walk for reference keywords, and a look at the root object for the three combinators. The fix here is to write the `Stem` schema directly into `items`.